Students using a lab-report coach can delete a false start from the chat and carry on. The saved history includes Claude's thinking blocks, and the developer wants a supported way to manage requests after such edits across the clouds that different schools use.

Thinking block-binding controls are the feature to look at. They consist of two parts, `thinking.block_binding` and `input_transformations`, and one beta enables them: `thinking-binding-controls-2026-08-01`. That beta name is identical on the Claude API, Claude Platform on AWS, Amazon Bedrock and Google Cloud Vertex AI, where the controls are in beta.

Microsoft Foundry support is unconfirmed, meaning it has not been verified either way. The coach therefore needs a second code path for schools on Foundry: wherever the beta header is rejected, the approach to use is strip-and-retry.